Payday is Friday at a landscaping company, three clients are late paying, and the owner isn't sure the bank balance will cover her crew.

The `/plan-payroll` command in the Claude for Small Business plugin addresses this in three parts. It checks that the business will have the cash, it chases overdue invoices, and it gets the payroll run ready. Submitting the run is left to the owner.

Three neighboring commands handle her other routine obligations. `/pay-the-bills` takes care of bills, `/restock` handles reorders, and `/tax-prep` covers quarterly taxes or 1099s. All of these workflows begin in approval mode, meaning Claude drafts and stages the work and nothing sends, posts, or pays until she gives the word.